Yusuf heads legal at a robotics startup and wants to know what he will actually receive if his team runs a vendor agreement through Claude. He mostly needs a quick verdict and the name of whoever must sign off.

The `/ip-clause-review` skill in the ip-legal plugin of Anthropic's claude-for-legal repository uses a fixed memo template. It opens with the work-product header and a title, followed by these fields:

```markdown
**Reviewed:** [date]
**Our side for IP:** [Granting / Receiving / Both]
**Governing law:** [jurisdiction]
```

Next comes a two-sentence bottom line on whether the IP allocation can stand and what has to change first, with issue counts by severity and the named approver from the practice profile. The remaining parts are the assignment gap check, clauses grouped Critical to Low, cross-clause consistency, the jurisdiction note and approval routing.